SSH remote sessions in Claude Desktop on 3P use Claude Code on the remote host, and that copy doesn't read the managed settings on the user's device. For a hook that has to run in every remote session, deploy Claude Code managed settings on the host in the same way as on a device. Plugin hooks in an SSH session run on the remote host, within limits.